To catch obvious deviations from an AI agent's expected behavior, an organization can set thresholds on metrics such as error frequencies, data access volumes and API call rates, then raise an alert whenever one is exceeded. No such alert should reach a person until an automated first-pass investigation has handled it. This pairing of thresholds and automated triage is the Foundation, or entry, tier of anomaly detection in Anthropic's Zero Trust for AI agents guide.